A dental clinic's scheduling agent keeps a queue of pending actions, filled from any tool call that hasn't been answered yet. One afternoon `claude-opus-5` asks to cancel an appointment, refuses before any result exists, and a different model takes over the turn. The cancellation now sits in the queue.

It must not be executed. The agent's requests enable Resumable Messages (a Claude API beta, header `resumption-2026-10-08`), under which the takeover adds a `fallback` block to the `assistant` message. The API skips every tool call that has no result and comes before a `fallback` block in that same `assistant` message, and the application must not run a skipped call.

The queue logic needs a position check: an unanswered call ahead of the `fallback` block never enters the queue. The complete tool call block itself stays in `messages`, sent back as received.